**After last night's sync, Claude started answering in a channel that had been switched off. We only removed settings. How?**

Removing can widen access. When a version-control sync clears a Claude Tag setting that your configuration doesn't declare, the channel or workspace inherits it again. If that channel stored `false` for `enabled`, clearing it can turn Claude on.

Guest policy, which sets what Claude does while a Slack guest is present, carries a similar risk. The `restrict` policy keeps Claude from answering while a guest is in the channel, and clearing it can let Claude answer then.

Before each sync through the Claude Tag API (beta, Claude Enterprise organizations only), check the pending changes for both cases: a cleared stored `false` and a cleared `restrict` guest policy.